`CLAUDE_PROJECT_DIR` is an environment variable that Claude Code sets in the environment of each stdio MCP (Model Context Protocol) server it spawns. A stdio server is one that runs as a local process on your machine. Reading the variable from inside the server process lets the server resolve paths without depending on its working directory.

In Node:

```js
process.env.CLAUDE_PROJECT_DIR
```

In Python:

```python
os.environ["CLAUDE_PROJECT_DIR"]
```